**Is Claude's pull request review one generic pass over the diff?**

*I assumed a single reviewer reads everything and leaves a summary.*

It can be more specialized than that. When a PR opens, Claude can dispatch a team of code review agents, and each agent concentrates on a different concern, such as logic errors, security issues or performance regressions. The agents post their findings as inline comments on the PR.

Anthropic built this Claude Code capability for its own team first. Code output per engineer had increased significantly, and reviews had become the bottleneck in getting that code shipped.